List Dreams is a beta endpoint of the Claude API, called with an HTTP GET request to the path `/v1/dreams`. It returns the dreams that exist in the workspace. The ordering is fixed by recency: the newest dream comes at the top of the response and older ones follow.

```
GET /v1/dreams
```